The tax-season-organizer skill in Anthropic's Small Business plugin computes federal income tax by applying the bracket rate appropriate to the user's business type and estimated annual income. It defaults to 22% unless the user states their bracket, and Claude must note that assumption explicitly. Total annual liability equals federal income tax plus self-employment (SE) tax. The quarterly payment equals (total annual liability − payments made) ÷ quarters still ahead.